**Our gateway cleans up requests by dropping fields it doesn't know, and it sometimes adjusts the system prompt. Since we put Claude Desktop behind it, every turn feels slow and expensive. Related?**

It could well be. Sessions in Claude Desktop on 3P (third-party) send `cache_control` breakpoints with each turn, which is how they use prompt caching. The LLM gateway must forward those fields, or translate them for your upstream provider.

Two gateway behaviors defeat the cache: stripping `cache_control`, and changing the system prompt or the tool list from one request to the next. With either one, the provider reprocesses the whole conversation on every turn, at full input-token cost and with higher latency. Keep `cache_control` in the request, and keep the system prompt and tools stable between requests.